**A projected 70,000 labor hours a year**

Over 70,000 labor hours a year were projected to move from manual compliance checks to teammate training and floor presence. Those hours come from a paper-and-highlighter check of supplies and compliance items that takes each event manager, the person overseeing in-store product demos, 20 to 30 minutes per shift. The planned replacement was a photo of the cart setup that returns a verified compliance check within minutes. Advantage Solutions made the projection and was building the tool partly with Claude Code.